**Where to start reading about the Claude Agent SDK**

The Claude Agent SDK is a library that gives a Python or TypeScript application the tools, agent loop and context management behind Claude Code. An agent, in this setting, is an application that finishes a task by planning its own steps and calling tools that read files, run commands or edit code.

A newcomer usually begins with the Agent SDK Quickstart in the Claude Code docs. It covers installing the SDK and setting an API key, and then leads the developer through building a first agent. That first agent has a concrete job: it finds bugs in existing code and fixes them.

The bug-fixing exercise is a good way to meet the central idea of the SDK, the agent loop. The agent loop is how Claude plans its work, calls tools, and decides when a task is done. With the Agent SDK, the developer does not have to write this loop, because the library supplies the same one that powers Claude Code. The Claude Code docs devote a page, titled Agent loop, to explaining it.

After the first agent runs, the next need is usually exact API detail. The Agent SDK comes as a TypeScript SDK and a Python SDK, and the Claude Code docs give each its own full API reference with examples. A Python developer reads the Python reference, and a TypeScript developer reads the TypeScript one.